**Questions and answers: auditing API keys through the Claude Admin API in Python**

*How do I see which keys are live in a workspace?*
The Admin API, which manages an organization's resources from code, offers a filtered list. With `client = anthropic.Anthropic()`, call `client.organization.api_keys.list(limit=10, status="active", workspace_id="wrkspc_...")` and loop over the result. Each item exposes `id`, `name` and `status`.

*How can I tell whose identity a key uses?*
Read `principal`. For a personal key it is `{"type": "user_actor", "user_id": "user_..."}`, which points to a user. For a service account key it is `{"type": "service_account_actor", "service_account_id": "svac_..."}`, which points to a non-human identity. Workspace keys have `null` in this field.

*Does `principal` also say where the key works?*
No, that is the job of `scope`. The value `{"type": "workspace", "workspace_id": "wrkspc_..."}` limits a key to the one workspace it names. The value `{"type": "organization"}` marks a key that is usable across several workspaces.

*I found a key that should no longer be used. What turns it off?*
Pass its ID to `update` with `status="inactive"`. The same method renames a key through `name`, and both can go in one request:

```python
api_key = client.organization.api_keys.update(
    "apikey_01Rj2N8SVvo6BePZj99NhmiT", status="inactive", name="New Key Name"
)
print(f"name: {api_key.name}")
print(f"status: {api_key.status}")
```

The object that comes back includes the key's `id`, `name` and `status`, so the script can print them to confirm the change.